**Amazon Bedrock, Google Cloud's Agent Platform, and Microsoft Foundry for Claude Code**

Amazon Bedrock, Google Cloud's Agent Platform, and Microsoft Foundry are three API providers through which Claude Code can connect to Claude. Each lets an organization inherit the compliance controls and billing it already has with that cloud. Amazon Bedrock carries over existing AWS controls and billing, Google Cloud's Agent Platform does the same for GCP, and Microsoft Foundry does so for Azure.